A QA engineer testing an internal agent sees it look up all the sign-in information for a Model Context Protocol (MCP) server correctly, yet every retry is still rejected as unauthorized. She needs to know which steps are missing from the test trace.

In the flow of MCP proposal SEP-985 (created 2025-07-16), discovery alone grants no access. After the client fetches the authorization server metadata with `GET /.well-known/oauth-authorization-server`, three steps remain:

1. The client and the authorization server run the OAuth 2.1 authorization flow.
2. The client sends a token request to the authorization server and receives an access token.
3. The client sends its MCP request to the MCP server with that access token and gets the MCP response.

Communication then continues with the valid token. She checks the trace for each step, using the current MCP specification as the authority, since SEP-985 is Final and historical.